**Where the deny reason is recorded**

Rereading the error body will not explain a rejected federation exchange. When an AWS workload posts its identity token to `https://api.anthropic.com/v1/oauth/token` and gets back status `401`, type `authentication_error` and the text `Authentication failed`, the response is opaque. To learn why Workload Identity Federation denied the request, sign in to the Claude Console and open `https://platform.claude.com/keys/workload-identity?tab=history`, the authentication history page.